**What do the `cut` and `tr` steps do in the CA fingerprint commands for Claude Enterprise MCP tunnels?**

They reformat the output of `openssl x509 -noout -fingerprint -sha256`. `cut -d= -f2` drops the label before the equals sign, `tr -d :` removes the colons, and `tr A-F a-f` lowercases the hex digits. What remains is 64 hexadecimal characters, which you match to a certificate authority (CA) under **Certificates** on the tunnel's page. The commands for Helm, Docker Compose and your own server certificate all end this way and differ only in how they read the certificate. The Docker Compose version shows the whole pipeline:

```bash
sudo cat data/ca.crt | openssl x509 -noout -fingerprint -sha256 | cut -d= -f2 | tr -d : | tr A-F a-f
```

Releases before 3.0.0 get the fingerprint from the Anthropic account team.